**Learning why the prompt cache did not fully reuse a prefix**

When a Claude Messages API request fails to fully reuse the cached prefix of a previous request, the response can state the cause. The previous request is the one that `diagnostics.previous_message_id` identifies, and the comparison runs in the background. Should the response be serialized before that comparison finishes, the cause shows as `null`, which signals a pending diagnosis. The field that carries the cause is `diagnostics.cache_miss_reason`.